Jamal publishes a Claude Code mod that watches every other mod's interface, and his users run a mix of old and new Claude Code versions.

The rules for `plugin`, the matcher (filter) field that selects whose interface a hook handles, changed in v2.1.323. Before then, a hook with no `plugin` ran for every mod and a hook with `{ plugin: '*' }` didn't run. To match every mod on both sides of that version, Jamal uses the regular expression `{ plugin: /./ }` on `ui.press`, `ui.input`, and `ui.select`. For `ui.focus` and `ui.render`, he registers the wildcard `'ui.*'` with no matcher and checks the event's name in `next.event`:

```javascript
on('ui.press', { plugin: /./ }, hook)

on('ui.*', async ($, e, next) => {
  if (next.event !== 'ui.focus') return next(e)
  // handle ui.focus here
  return next(e)
})
```

Here `hook` is his handler, and `next(e)` passes other events on unchanged.